**Why the Agent SDK notebooks are read in sequence**

New concepts and capabilities arrive one notebook at a time in the Claude Cookbook's Python series on the Claude Agent SDK, and every notebook builds on its predecessor. Jumping into the middle therefore means missing material that a later notebook rests on. The recommended route is to take the series from the start and move forward, and the starting notebook is the one-liner research agent.